**How does Claude link up with BioRender?**

*New to this. What is the mechanism behind the BioRender integration in Claude? I want to know which Claude feature to look for.*

Look for connectors. The BioRender integration relies on Claude's ability to use remote connectors, and BioRender is added to Claude as one of them. An individual user opens BioRender in Claude's connectors directory, connects it and authenticates with a BioRender account. On Team and Enterprise plans, an Organization Owner adds it for the team under Organization settings > Connectors. Once that remote connection is in place, you can search BioRender's templates and your own BioRender files directly from Claude. BioRender's MCP Server Documentation holds the technical details of the integration.